A security operations analyst notices outbound traffic from an employee's laptop during a long Claude task. The firewall log shows the laptop's normal address, yet the endpoint agent on that laptop lists no script or shell process that would explain it. She suspects the agent has failed.

The agent may be working fine. Claude Desktop on Claude for Government runs the code and shell commands from Chat and Cowork inside a sandbox, which is a dedicated local virtual machine. Traffic from that virtual machine leaves from the device's own IP address, so it appears under the laptop's address. Endpoint security software on the device, however, doesn't see processes inside the virtual machine.

The analyst should expect both observations together during Chat file analysis or a Cowork session: network activity attributed to the laptop's IP address, and no matching sandbox process in the endpoint software's view.